# Troubleshooting sign-in after publishing split metadata

This entry covers Claude Enterprise connectors reached through an MCP tunnel after split metadata has been published. Split metadata means that the authorization server's and MCP server's OAuth metadata documents were edited to direct Claude to the authorization server route's tunnel hostname.

**Claude refuses the sign-in after the redirect.** Inspect the redirect for an `iss` value (RFC 9207). When present, it must equal the new `issuer` exactly. For an authorization server that adds its own issuer to the redirect, as Keycloak does, use the **Tunnel OAuth configuration** connector setting as the method.

**Tokens or other applications are affected by the issuer.** The edit changed `issuer` to the tunnel hostname. If that value appears in tokens, make the MCP server accept both the old and new values, and check each other application that validates it.

**The two documents disagree.** In `/.well-known/oauth-protected-resource`, `authorization_servers` must hold the new `issuer` with any path, for example `["https://auth.abc123.tunnel.anthropic.com"]`.

**Claude Code on a member's computer can no longer sign in.** All clients reading the documents now receive tunnel hostnames, which only Claude can connect to. Organizations with clients on their own network should use Tunnel OAuth configuration in place of split metadata.

**Claude isn't using the edited documents.** The fix depends on the connector. If it has Tunnel OAuth configuration on, an Owner removes it and adds it back with the setting off, and members reconnect. If none exists, an Owner adds one with the setting off. Otherwise, allow 5 minutes, after which Claude rereads the metadata at the next sign-in.